`claude_code_credential_revoked` (schema object `ClaudeCodeCredentialRevoked`) is an activity in the Claude Compliance API feed at `GET /v1/compliance/activities`. It records the revocation of a Claude Code credential, and it covers four kinds: runner pool keys, agent proxy keys, runner tokens and session tokens. The activity describes the revocation only. The credential itself is never recorded in it.